`system`, set to a plain string, gives Claude a standing role in a request made with the Claude API TypeScript SDK. It is a top-level field of the object passed to `client.messages.create`, at the same level as `model`, `max_tokens` and `messages`. The user's actual question stays in `messages`. In the request below, the `system` string describes a coding assistant that supplies Python examples, and the user asks about reading a JSON file.

```typescript
const response = await client.messages.create({
  model: "claude-opus-5-6",
  max_tokens: 16000,
  system:
    "You are a helpful coding assistant. Always provide examples in Python.",
  messages: [{ role: "user", content: "How do I read a JSON file?" }],
});
```